Kofi is writing a lightweight MCP server that POSTs build results to callback URLs. He would like to keep registrations in memory and avoid a database, but fears stranding clients after a crash or holding entries for clients that disappeared.

The lever is the TTL, the lifetime his server grants each webhook subscription in the MCP Events Extension (SEP-3415, created 2026-10-05, status Final). A server that wants soft in-memory state grants short TTLs. Clients hold the canonical subscription list, refresh under the TTL and rebuild server state by resubscribing. As a result, a crash never orphans a client, and a vanished client never leaks resources.

The opposite choice carries a duty. If Kofi grants long or no-expiry TTLs, his server opts into persisting those subscriptions for the granted lifetime.